**Q: What goes in the summary at the top of a claude-tag-oncall handoff report?**

That summary is the TL;DR. In the report template for the `oncall-handoff` skill of Anthropic's claude-tag-oncall plugin, it is two short sentences written so that a reader with no context can follow them. Between them, the sentences cover three things: whether anything is degraded right now, what is most likely to page the incoming oncall next, and the one open item they must not drop. Humor is ruled out for this part of the report; the template's guidance ends with "No jokes here."